Some Claude Enterprise admins want Claude Code to follow only the policy that the organization has set in managed settings. Limiting hooks so that nothing runs except managed and admin-approved ones takes `"allowManagedHooksOnly": true`. Permission rules have a separate switch. It stops individual users and project settings from contributing rules, leaving the managed ones as the only rules in force, and it is turned on with `"allowManagedPermissionRulesOnly": true`.